The base price of Claude Haiku 5.5 starts at $0.10 per million input tokens and $0.50 per million output tokens. These are "from" prices, so they mark where pricing begins. The legacy Claude Haiku 4.5 costs $1 / MTok for input and $5 / MTok for output, where MTok means one million tokens. Each starting figure of the current Haiku model is one tenth of the matching Claude Haiku 4.5 rate.